**Q: IT sent us a new gateway token for the Claude add-in. I pasted the old one in by hand back when I set it up. How do I switch, and do I lose anything?**

Sign out of the add-in and sign in again with the new token. In the Claude Office add-ins (Excel, PowerPoint, Word, Outlook), LLM gateway tokens entered manually in the add-in UI don't refresh automatically, so each rotation needs this step.

Be aware of the cost in Outlook: signing out deletes saved Claude for Outlook conversations. To avoid this at every rotation, your IT team can deliver the gateway configuration through a bootstrap endpoint, which keeps the token current so that users don't have to sign out.